**Order of operations for a missing declaration**

A birdwatching app identifies calls from long field recordings. It tells Claude that analysis is underway and supplies the species list later. It also has an old custom tool named `wait` that delays reminders. The Claude Messages API responds with a 400: `a request with a running or late result needs an entry for the wait tool`.

The reminder tool doesn't count as the wait tool that async tools require, despite its name. The repair goes in this order:

1. Rename the custom tool, for example to `delay_reminder`.
2. Rename its earlier calls in `messages` to match.
3. Declare the wait tool in `tools`.

If the app keeps its conversations on a message thread, one more constraint applies. A continue request can't send `tools`, so the developer replays the conversation in a new create request that declares the wait tool.